The `k12-lesson-differentiation` skill in Anthropic's k12-teacher-skills repository, which turns an existing lesson into tiered versions, lists three things for Claude to extract once a Social Studies standard has been resolved in the Learning Commons Knowledge Graph. These are the verbatim statement text of the standard, its `code`, and its `caseIdentifierUUID`. Claude is told to store the `caseIdentifierUUID`, which the skill describes as "required for all subsequent calls." The skill also instructs Claude to use the statement text verbatim in all output.